**Q: We're on a Claude Enterprise plan and I want to script the creation of access groups instead of clicking through settings. Is there an endpoint for that?**

Yes. The Claude API has a Create RBAC Group endpoint, `POST /v1/organizations/rbac_groups`, which adds a new RBAC Group to your Claude Enterprise tenant. You send a JSON body with the group's `name`, and the response is an `RBACGroup` object describing the group that was made.

One condition matters before you build on it: the RBAC Groups API is offered to Claude Enterprise organizations only. Your organization meets that condition, but a script written against this endpoint is not usable by an organization that is not on Claude Enterprise.